**New to this API. I only got part of my organization from the effective spend limits report. How do I ask for page 2?**

There is no page number to increment. List Effective Spend Limits (`GET /v1/organizations/spend_limits/effective`), a Claude API endpoint for Claude Enterprise organizations, uses a cursor. The response includes a `next_page` field, which is either a string or null. When it is a string, send that value back as the `page` query parameter on your next request:

```bash
curl -G https://api.anthropic.com/v1/organizations/spend_limits/effective \
    --data-urlencode "page=$NEXT_PAGE" \
    -H 'anthropic-version: 2026-10-21' \
    -H "Authorization: Bearer $ANTHROPIC_API_KEY"
```

Here `$NEXT_PAGE` holds the `next_page` string from the previous response. The cursor is opaque, so pass it along unchanged and don't try to parse it or build one yourself.